**I ran an Auto mode action through our gateway in Claude Desktop. Where do I see whether the provider actually reviewed it?**

The result is in the diagnostic report, and you should export it immediately after the action. Open **Help > Troubleshooting > Generate Diagnostic Report** and select **Export to file**. Inside the saved `.zip` file, open `cli-diagnostics-log.txt` and search for lines whose `event` is `cli_api_auto_mode_server_check`. Those lines record what happened with the model provider's review. All sessions on the device share this log, so it can hold entries unrelated to your test. Read only the lines with a `timestamp` later than the UTC time you noted before you started the test session.